# Code review: a `TaskCreated` hook for Claude Code

The submitted Bash command hook runs when Claude Code creates a task, reads the event JSON from stdin, logs who created the task, and checks the title.

```bash
#!/bin/bash
INPUT=$(cat)
TASK_SUBJECT=$(echo "$INPUT" | jq -r '.task_subject')
TEAM=$(echo "$INPUT" | jq -r '.team_name')
MATE=$(echo "$INPUT" | jq -r '.teammate_name')
AGENT=$(echo "$INPUT" | jq -r '.agent_id')
echo "$TEAM $MATE $AGENT" >> tasks.log

if [[ ! "$TASK_SUBJECT" =~ ^\[TICKET-[0-9]+\] ]]; then
  echo "Task subject must start with a ticket number, e.g. '[TICKET-123] Add feature'" >&2
  exit 2
fi

exit 0
```

**Title check: approved.** It takes `task_subject` with `jq -r`, tests for a `[TICKET-` prefix with digits and a closing bracket, sends the explanation to stderr, and uses `exit 2` to block and `exit 0` otherwise.

**`team_name`: remove.** The value is a name derived from the session, like `session-a1b2c3d4`. It is optional, it is deprecated on both `TaskCreated` and `TaskCompleted`, and a future release will drop it.

**`teammate_name`: handle the missing case.** It names the teammate creating the task (or completing it, on `TaskCompleted`) and may be absent. The same applies to `task_description`, the detailed description, if the script later reads it.

**`agent_id`: note two conditions.** On these two events, this common input field identifies the subagent or in-process teammate acting on the task. It needs Claude Code v2.1.290 or later, and even then it may be absent.

**`task_id`: add to the log.** The task's identifier and its title, `task_subject`, are the two task fields that both events deliver without an "optional" caveat, so a log line built on them does not depend on who created the task.